**Q: Our agents share one document and just keep replying to each other's notes, burning tokens and never finishing. What is this, and how do we end it?**

A: That is a reactive loop, which Anthropic's April 10, 2026 post "Multi-agent coordination patterns" calls the harder failure mode of the shared state pattern. Agent A writes a finding, Agent B writes a follow-up, Agent A responds, and the work never converges. The post treats this as a behavioral problem that needs first-class termination conditions: a time budget, a convergence threshold (no new findings for N cycles), or a designated agent that decides when the store contains a sufficient answer. Systems that treat termination as an afterthought tend to cycle indefinitely or stop arbitrarily when one agent's context fills.